# Review notes: a sponsor reads an MCP traceability file

Under SEP-2484 (created 2026-03-27), an in-scope Model Context Protocol (MCP) Standards Track SEP needs a traceability file before it becomes `Final`. The file, named `sep-NNNN.yaml`, maps each normative requirement to a check or to a documented exclusion. Suppose an author submits this excerpt for a hypothetical SEP 1234:

```yaml
sep: 1234
spec_url: https://modelcontextprotocol.io/specification/draft/section#anchor
requirements:
  - check: sep-1234-foo-present
    text: "MUST include `foo` in the response"
  - text: "MUST retry on 503"
    excluded: "Requires fault injection; not currently supported by framework"
```

**Reviewer's role.** I am commenting as the sponsor. SEP-2484 makes the sponsor responsible for ensuring that a conformance test gets written, since that person already guides the SEP through review, follows the reference implementation and handles status changes.

**Completeness.** The SEP also says that invalid `baz` values MUST be rejected, and I see no row for it. Coverage counts as sufficient when the file is complete, which means that each normative statement has a row holding either a check or a stated exclusion. Please add one.

**The 503 row.** This is a framework gap: the behavior is observable, but the framework cannot express it yet. It should link a tracking `issue`.

**Exclusion ratio.** I watch the balance across the whole file. Eight exclusions among ten MUSTs would mean one of two things. The SEP may be truly hard to test, and the tracking issues would explain why, or the test author quit early, and I should push back.

**What I am not judging.** I do not read the test code, which gets the conformance repository's normal review. Conformance maintainers do not rule on sufficiency either. SEP-2484 rejected that option because it would concentrate veto power in a group that was not elected to approve specification changes.